**`github_repository` resources are rejected on self-hosted environments**

A `github_repository` resource, like a `file` resource, can't be attached to a Claude Managed Agents (beta) session whose environment is self-hosted. Scheduled deployments that target such an environment follow the same rule, and `memory_store` is the only resource type supported. The API answers a session that includes an unsupported type with a 400 error, and the message never says which type caused it:

```text
Environment env_... is a self-hosted environment. `resources` are not supported with self-hosted environments.
```